**How does Anthropic test whether Claude can handle an analyst's day-to-day work? I'd like to know what goes into the score.**

Anthropic runs an internal evaluation called Real-World Finance, which it described in its February 5, 2026 article on Claude Opus 4.6. The evaluation covers about 50 investment and financial analysis use cases, spanning the generation and review of spreadsheets, slide decks, and word documents. These are tasks that analysts commonly perform in investment banking, private equity, public investing, and corporate finance.

The test uses a combination of code execution and tool use agentic harnesses. Scoring combines rubrics and preferences that gauge finance domain knowledge, task completeness and accuracy, and presentation quality.